A consultant on a Pro plan has a customer meeting tomorrow, no slides yet, and an evening of packing ahead. Dictating reminders to build the deck later would only postpone the work. Claude's voice mode accepts tasks on Pro, Max, Ultra, and Team plans, though not on Free or Enterprise plans or in Claude for Apple Watch. The consultant starts voice mode in a chat and says what is needed: "I'm meeting a customer tomorrow. Find my notes from our last few calls and make me some slides." The conversation can continue while Claude works, and Claude reports on the results as they talk. Afterwards, the finished slides can be opened in the same chat. Tasks count toward usage limits, so the consultant may reach those limits sooner than in a regular voice conversation.